A small team's research assistant has two kinds of job: tagging incoming articles by topic, and working through contradictory reports to reach a judgment. To speed it up, one developer proposes moving everything to the smallest, cheapest Claude model on the price list.

Model size and sticker price alone are poor guides on the Claude API. The Claude Cookbook advises comparing settings, meaning model and effort level together, on your own eval. Its November 2, 2026 results show why: Haiku 5.5 at high effort had a slower 90th-percentile task time (15.7s) than Opus 5.5 at medium (11.8s), and Sonnet 5.5 at medium lost 3.9 points of accuracy.

For speed, the recommendation is to move only jobs that need little reasoning to a smaller model. Here, tagging is the candidate for Sonnet 5.5 or Haiku 5.5, checked for accuracy, output tokens and seconds, while the judgment work stays put.